When a first draft falls short, structured feedback loops can produce a better result, at the price of multiplied token usage and extra iteration time. Work that fits this trade includes code generated against specific standards, customer communications, and technical documentation. In "Common workflow patterns for AI agents—and when to use them", Anthropic calls the pattern that serves this need the evaluator-optimizer workflow.